`for batch in client.messages.batches.list(limit=20):` is a loop in the Anthropic Python SDK that visits all Message Batches, the asynchronous groups of Claude Messages API requests. It does not stop at the end of the first page, because iterating the returned object auto-paginates. Every batch that the loop yields exposes `batch.id` and `batch.processing_status`.

```python
import anthropic

client = anthropic.Anthropic()

for batch in client.messages.batches.list(limit=20):
    print(batch.id, batch.processing_status)
```